**Why did the follow-up call not reuse the cached prompt?**

Priya maintains a recipe assistant that sends the same long instructions on every call, yet some follow-up calls seem to process the whole prompt again. She has been saving request bodies to disk and comparing them by eye.

The Claude Messages API (POST `/v1/messages`) can do that comparison for her through cache diagnostics. When her request supplies `diagnostics`, with `diagnostics.previous_message_id` identifying the earlier request, the response's `diagnostics.cache_miss_reason` explains why the prompt cache could not fully reuse that request's prefix. Its `type` is one of six values: `model_changed`, `system_changed`, `tools_changed`, `messages_changed`, `previous_message_not_found` or `unavailable`.

Two nulls mean different things. A null `diagnostics` means the request did not supply `diagnostics` or no cache divergence was detected. A null `cache_miss_reason` means the diagnosis is still pending, because the response was serialized before the background comparison completed.